**Shared request defaults that fail on `claude-opus-5-6`**

A wrapper library might attach the same token-sampling options to every Claude API call regardless of model. When one of those calls targets Claude Opus 5.6 and returns a 400 error, the attached options deserve a look: sampling parameters can produce that error on this model. To see how such settings are treated, open the migration guide for Claude Opus 5.6 on Claude Platform and go to its "Request requirements" heading.